**Cache diagnostics reached general availability in PHP**

PHP developers looking for cache diagnostics got generally available support on 2026-09-28. It appears on both the request parameters (`MessageCreateParams`) and the resulting `Message`, each time as `diagnostics`. The set of thinking types grew by one on the same date, with the addition of `between_tools`. The release carrying these two changes was version 0.52.0 of the Anthropic PHP SDK.